Wei's launch script starts a long-running process in the background and then prints status lines. Every so often one of those prints fails with a write error containing `Resource temporarily unavailable`, and the script quits.

The background process is `claude self-hosted-runner`, which serves cloud sessions for a Claude Code self-hosted environment (public beta, Team and Enterprise plans). Starting the self-hosted orchestrator from a script can produce the same symptom. Wei's script shares its stdout or stderr with the process it started, and that process has switched the shared pipe or socket to non-blocking mode. When the pipe is full, a write from the script fails with this operating-system error instead of waiting. Under `set -e`, that failure makes the script exit.

Sending the runner's output to a file with a shell redirect such as `>> "$HOME/claude-runner.log" 2>&1` stops the error.